**Worked example: sending a Claude Doc to an outside reader**

Priya works at a company on an eligible Claude Team plan. She has just written a new project summary in Claude Docs and wants Tom, a freelance designer outside her organization, to read it. Tom has no Claude account.

*Does Tom need to sign up?* For most new docs, no. Anthropic's Claude changelog entry of Dec 14, 2026, listed under Artifacts, says that most new Claude Docs shared with the "Anyone with the link" option now open for people without a Claude account. An outside reader like Tom can therefore usually go straight to the doc without creating an account first.

*Is Priya allowed to share this way?* That depends on her organization. On Team and Enterprise plans, organization Owners decide whether people can share with Anyone with the link. The control is External sharing, located in Organization settings > Artifacts. In this example, an Owner at Priya's company has allowed it.

*What does Priya do?* She opens the summary, clicks Share, and chooses Anyone with the link. She then passes the link to Tom.

*What can Tom do with it?* He can read the summary and nothing more, because people who open a Claude Doc from the link can only view it. If Tom notices a wrong date in the summary, he cannot fix it through the link and has to tell Priya instead.